**Adding a workspace to a telemetry destination in the Claude API**

*Question: I've been working with the Claude API's organization endpoints for a while, and I want to put a workspace on a telemetry destination's list. My understanding is that it's a POST with the workspace's ID in the URL, one workspace per call. Have I got that right?*

Yes. The endpoint is called Add a Telemetry Destination Workspace, and it adds one workspace to a destination's workspace list:

```
POST /v1/organizations/telemetry_destinations/{destination_id}/workspaces/{workspace_id}
```

Two identifiers go in the path. `{destination_id}` names the telemetry destination whose list changes, and `{workspace_id}` names the workspace being added. Because the path holds a single `{workspace_id}`, adding three workspaces through this endpoint takes three requests.